**Subscriptions and refunds in Claude Enterprise domain claiming**

Domain claiming in Claude Enterprise handles paid personal plans at the claim's 30-day deadline: Pro and Max subscriptions are canceled automatically with a prorated refund, and any usage credits left on the account are refunded too. App Store subscriptions are the exception, because domain claiming cannot cancel them. Anyone who purchased Pro or Max through the Apple App Store has to cancel the subscription personally in their Apple ID settings.